A shared configuration module at a food-delivery company stores one string, `claude-fable-5-2`, for every environment. The team building the courier-dispatch assistant deploys through Amazon Bedrock and asks whether that string applies to them.

It doesn't, because Amazon Bedrock identifies these models by inference profile ID rather than by the Claude API model ID. Bedrock also serves them on the `bedrock-runtime` endpoint only. Example inference profile IDs are:

- Claude Fable 5.2: `global.anthropic.claude-fable-5-2`
- Claude Mythos 5.2: `global.anthropic.claude-mythos-5-2`

The dispatch team should add a Bedrock-specific entry holding the Claude Fable 5.2 profile ID and point its client at `bedrock-runtime`. The Claude Mythos 5.2 profile is only for organizations verified through Anthropic's verification programs, such as the Cyber Verification Program.